Daily Claude use by a company's own analysts and engineers doesn't have to fall outside the safeguards that the company provides to its customers. Employees work in a separate organization, called the internal organization, and it can be brought under Enterprise Frontier Safeguards (EFS) on the same EFS terms. EFS is currently in beta.